**I mostly drive my Claude Code session from the browser with Remote Control. How do I get my custom output style applied if /output-style only offers built-ins there?**

There are two routes, and neither goes through the remote `/output-style` command. The first is a setting: put the `outputStyle` key, with your custom style, in the project's `.claude/settings.local.json`. The second is to go to the session's own terminal, if the session has one, and run `/output-style <style>` there with your style's name. Over Remote Control itself, or in a message relayed into the session, Claude Code limits `/output-style` to built-in styles because that turn may not come from the account owner.